`DefaultAsyncHttpxClient` is the async counterpart of `DefaultHttpxClient`, and the Anthropic Python SDK supplies both for customizing the HTTP layer beneath Claude API calls. They are preferred to a raw `httpx2.Client` for one reason: they preserve the SDK's default timeouts and connection limits. A client from the `httpx` package must never be passed in. Since version 1.0 the `anthropic` package has been built on `httpx2`, and objects from `httpx` are rejected or fail at request time.